Keeping requests flowing through a Claude Enterprise MCP tunnel means never letting a date lapse unnoticed. Begin by noting how the install gets its certificates (setup token, your own CA, or your own server certificate), since that choice decides where each date lives and what to do about it. Then put a separate reminder on the calendar for the certificate authority (CA), the server certificate, and the connect token. These are the tunnel credentials, and traffic stops working if even one runs out.